What happens when a customer asks something the FAQ only half answers? Tomás, who runs a small electronics shop's help bot, has no test for that. The Claude Cookbook recipe "Generate synthetic test data for your prompt template" (August 2024) shows one way to get such tests. The Python notebook calls the Claude API with `MODEL_NAME = "claude-sonnet-5-5"` and has Claude write a plan before filling in a template's variables. In the example output for an Acme Corporation support template with DOCUMENTS and QUESTION variables, Claude planned a question about returning a product that has an exception in the policy, plus a related follow-up that the documents only partly cover. Tomás can generate cases from his own template and edit the planning text to request that same pairing of an exception and a partly covered follow-up.